The `setup-zoom-websockets` skill, part of the partner-built Zoom plugin in Anthropic's `anthropics/knowledge-work-plugins` GitHub repository, states a basic requirement for Zoom WebSocket connections: they need periodic heartbeats. A heartbeat is a small signal sent at regular intervals to show that a connection is still in use. The skill gives the reason directly: "Zoom will close idle connections." A client that receives Zoom events over a persistent WebSocket therefore has to keep signalling on it.